**Claude apps gateway logs in Claude Code 2.1.334**

The logs of the Claude apps gateway were improved in three ways in Claude Code 2.1.334, dated December 1, 2026. The gateway wrote fewer warnings while Postgres or an upstream was down. It wrote no warning when a client disconnected before the reply started. And the audit rows for some refused requests, though not all of them, began to include the model.